**The sandbox warning that survived a merge**

An IT administrator at an architecture firm wanted to remove a sandbox warning from Claude Desktop sessions on a shared Linux workstation reached over SSH. She set `parentSettingsBehavior` to `"merge"` in the workstation's Claude Code managed settings, and the warning stayed.

Her configuration sets `sshHostSandboxUnavailable` to `refuse`, the value that stops SSH sessions where the policy's sandbox can't start. Under it, Claude Desktop shows the `overridden` warning when Claude Code reports commands in `sandbox.excludedCommands`, a list of commands that the sandbox doesn't cover. Setting `parentSettingsBehavior` to `"merge"` doesn't clear that warning.

The fix is to remove the `sandbox.excludedCommands` entries from both places:

1. The SSH user's `~/.claude/settings.json` on the host.
2. The Claude Code managed settings that apply on that host.